**Our report of Claude Tag Bundle changes joins on repository names from `github_access_changes`. Is that safe?**

Join on GitHub repository IDs instead. In the Activity Feed event `ccr_agent_proxy_profile_updated`, a name in `github_access_changes` can be out of date, so `repo_ids_added` and `repo_ids_removed` are the fields to rely on.

Names can also be absent. Removed repositories are identified by ID alone when the change was made with the API and your organization stores data outside the US. The same happens when your organization uses a customer-managed encryption key, might use one, or couldn't be checked for one. A report keyed on names would miss those removals. The Claude Tag API, currently in beta, is offered only to Claude Enterprise organizations.